**Sending a prompt to Claude Code from TypeScript or Python**

Calling Claude Code from application code follows a two-part pattern. First, supply a prompt and options: a permission mode, a system prompt, or `allowedTools` to set what Claude is permitted to do. Second, loop over the messages that stream back from Claude and process them to suit your application. The primitives match those of the Claude Code CLI, and the pattern holds in Python and TypeScript alike. Its entry point is the Agent SDK's `query` function.